The makers of a murder-mystery party generator moved their C# service from Claude Opus 5 to Claude Opus 5.6 by editing only the model name. They never configured how deeply the model should reason over clues and alibis, and now they want to know whether that unset level carried over.

It did not, because the two models start from different defaults. On Claude Opus 5.6, Claude Sonnet 5.6 and Claude Opus 5.5, thinking depth is controlled by effort, which the Anthropic C# SDK exposes as `OutputConfig.Effort`. Left alone, effort is `medium` on those three models. Claude Opus 5 defaults to `high`.

To request the level that the service had on Claude Opus 5, the team sets `OutputConfig.Effort` to `high` explicitly. A thinking budget is no substitute: these three models always think, and they answer a budget with a 400.